Kati Jo Hodges, Director of Operations at Premier Geotech and Testing in Baton Rouge, Louisiana, spoke about Claude during the first leg of Anthropic's Claude SMB Tour. "The thing that makes it most beneficial to us are the integrations," she said. Her company talks to Claude through Slack, and it integrates with Intuit QuickBooks. She added that it pulls information from everywhere so that it is all in one place.